Two colleagues at a credit fund disagree about tailoring Anthropic's financial services plugins for Claude. The operations lead can't program and assumes she needs a server and an engineer. The quantitative developer has a Python calculation he wants to bundle in and doubts that there is a place for it.

Both can proceed, because the plugins are file-based. A skill within a plugin can include executable scripts written in Python, JavaScript or Bash, kept in a `scripts/` directory, which is where the developer's calculation goes. That directory is optional. The operations lead can still customize a plugin without writing code or setting up infrastructure. She can ask Claude to customize the plugin for the firm, or add the fund's terminology and processes to the skill files in the fund's own copy of the repository.